**Voyage AI access methods: Python, HTTP and TypeScript**

Voyage AI by MongoDB supplies embeddings (vectors of numbers that represent text) through three interfaces. The official `voyageai` Python package provides a client object with an `embed()` method. The Atlas Embedding and Reranking API accepts HTTP requests, for example from `curl` in a terminal. An official TypeScript client also exists. With a model API key from MongoDB Atlas, the Python package must be version 0.3.7 or later, and the TypeScript client needs its `environment` option set to `https://ai.mongodb.com/v1`. Anthropic has no embedding model, so Claude Platform developers obtain embeddings from a provider such as this one.